When sessions arrive in Claude Desktop on third-party (3P) without memory or project files, the first thing to check is what the user imported. A zip file can carry memory and project files, so their absence there has a fix. The other kind of source never brings them, which makes a sessions-only outcome normal: that source is a folder chosen for import in place of a zip file.